**Letting Claude read Teams meeting transcripts**

If Claude can't read Teams transcripts even though the Microsoft 365 connector was granted OnlineMeetings.Read and OnlineMeetingTranscript.Read.All, Microsoft's default is the likely reason: apps get no transcript access regardless of their permissions. The change belongs to a Teams admin, who goes to the Teams admin center, then Meetings > Meeting settings, and enables Microsoft Graph access in Transcript API access. For transcripts that show who spoke, the admin also chooses "Configure" and enables Include speaker attribution, which starts out off.